Each time a gardener opens a landscaping app's planting advisor, built on Claude Managed Agents, it asks again about soil type and shade, and it suggests the hydrangeas that she rejected last week. The developer has started pasting old chat excerpts into the first message by hand.

Nothing is broken. A Managed Agents session begins with a fresh context by default, and whatever state the agent built up disappears when that session ends.

Memory stores, a beta feature of Claude Managed Agents, carry information from one session into later ones. A memory store is a collection of text documents that the developer attaches when creating a session. It suits user preferences (no hydrangeas), project conventions, prior mistakes and domain context (clay soil, north-facing bed). With the same store attached to next week's session, the advisor can read what it wrote earlier.